# Audience summaries in the employment-legal internal-investigation skill

The employment-legal plugin in Anthropic's claude-for-legal GitHub repository includes a skill called internal-investigation, a shared framework for managing a workplace investigation from intake to final memo. Mode 5 of that skill drafts audience summaries, which are accounts of the investigation written for a particular reader. A user starts it with a command or by asking "draft a summary for [audience]".

```
/employment-legal:investigation-summary
```

The skill first tells Claude to ask who the audience is and what decision or action the summary supports. Three summary types correspond to the answers. An HR summary supports an HR decision on disciplinary action. A Leadership/Board summary supports a governance decision. An outside counsel briefing hands the matter off for litigation or deeper review.

The Leadership/Board version shows how the reader shapes the content. It states the allegation and scope in one paragraph, gives the key findings, and describes what the company is doing about the matter. Business impact or exposure appears only at a high level, with no specific legal analysis. The document opens with the plugin's work-product header, a label whose wording differs by the user's role.

The skill has a separate gate for drafts meant as external responses, such as a reply to a regulator. Internal memos, HR summaries and leadership briefings used only within the organization do not trip it. The skill's privilege caveat still covers them: marking a document does not itself create privilege.

After the draft, the skill tells Claude to close with a next-steps decision tree fitted to what was just produced. The five default branches are draft the X, escalate, get more facts, watch and wait, and something else. They are a starting point that can be changed, and the lawyer picks the branch.